Weeks before launch, a founder notices three loose ends in his Zoom app: nothing happens when a customer uninstalls it, the privacy policy was written for his website and never mentions Zoom, and the listing draft promises a feature that is only half built. He wonders whether these can wait. The Zoom plugin's Marketplace Publishing & ISV Guide treats all three as requirements. A Zoom Marketplace app must handle the `app_deauthorized` webhook event, which signals an uninstall. Its privacy policy must cover Zoom data usage. All advertised features must work. The guide lists falling short on any of these among the common reasons for rejection, under the names missing deauthorization handling, privacy policy issues and non-functional features.